Checking how well caching works in a Claude Managed Agents session calls for token counts split by kind. A model request might, for example, report 6656 `cache_read_input_tokens`, 0 `cache_creation_input_tokens`, 3571 `input_tokens` and 727 `output_tokens`. These four numbers are meant for analyzing efficiency and tracking cost. They are grouped in an object named `model_usage`, which the `span.model_request_end` event contains.